`autoVerify`, or auto-verify, makes Claude check its own code changes in the Code tab of Claude Desktop. After editing files, Claude takes screenshots, checks for errors, and confirms that the changes work before it completes its response. The setting is on by default, so nothing has to be configured to get this behavior. It can be disabled for an individual project.